**Briefing: trust and data privacy in Wordsmith's adoption of Claude**

**Subject.** Wordsmith supplies AI legal technology to in-house legal departments and runs its platform on Claude. This briefing covers the factors other than raw capability that Anthropic's case study of the company treats as important.

**The barrier.** Data privacy concerns stood in the way of legal AI adoption, and they were strongest in the European Union. Legal teams had three needs: absolute clarity on data handling, controls over jurisdiction, and the ability to provide detailed security documentation to their own clients. The case study says that technical capability could not make up for missing guarantees, since adoption remained impossible without them.

**The role of reputation.** Wordsmith's buyers are risk-conscious, and CEO Ross McNairn said Claude's trustworthy brand made it "a much easier sell" to them. He tied Claude's standing with lawyers to ethics, saying it is trusted "because of how seriously they take the ethical components." The case study adds that a lack of controversy and a strong ethical stance made Claude easier to sell to risk-averse legal departments.

**Evidence of acceptance.** According to the case study, Wordsmith's platform has passed stringent security reviews, among them an evaluation by Anthropic's own legal team. Its customers now run from major UK PLCs (public limited companies) to NASDAQ-listed companies. The case study's view is that technical capability combined with enterprise-grade security lets legal teams deploy AI assistance across their whole workflow while maintaining compliance standards.